**Q: I'm new to prompting. When I write sample conversations for a Claude customer support agent, what should be in them? Just simple product questions and answers?**

Each sample should represent your ideal customer interaction, meaning the exchange you would want a real customer to have with the bot. Plain product questions qualify, but Anthropic's guidance for support agents on the Claude API lets the samples go further. They can include guardrails, the limits on what the assistant says or does, and tool calls, where Claude signals your application to run a function.

In Anthropic's Acme Insurance chatbot, one sample politely declines a request for commercial insurance, which Acme doesn't sell. Another collects vehicle and driver details ahead of using a quoting tool.